**When can the application stop sending tool results?**

An application that has been feeding query results to a script written by Claude Opus 5.6 needs a signal that no more are wanted. In programmatic tool calling, where Claude's code calls your tools inside a code execution container (tool version `code_execution_20260120` or later), the workflow is over when the code has run to completion. The Claude API then returns a report of the run as a `code_execution_tool_result` block, followed by a `text` block holding the answer meant for the user. The marker on that response is `stop_reason: "end_turn"`.